Using Claude or Claude Code without a five-hour session limit is possible on one kind of individual subscription: a verified Ultra account. Ultra still has a weekly limit, so usage is not unlimited. Subscribers on Pro or Max face both a five-hour session limit and a weekly one. Fable is tracked under its own weekly limit, apart from the general one, on two plans: Max and Ultra.